**When we listed our connector I typed a client ID and secret for Claude into the developer portal. Will auto-connect sign-ins pick those up, or do I need to do something?**

You need to act. Sign-ins through Enterprise Managed Auth, the Claude Team and Enterprise feature also called auto-connect, don't use a client ID and secret that you entered in the developer portal.

If Claude is registered with you that way, email `mcp-review@anthropic.com` and include your listing's name and its exact server URLs. Don't put the secret in the email.

For Enterprise Managed Auth, your authorization server registers Claude through either a Client ID Metadata Document or a client that Anthropic set up for your server's URL. Dynamic Client Registration isn't supported.